For a business school class on technology adoption, a lecturer wants the view from the AI developer's side on why thousands of consultants took up a new tool so fast.

Steve Corfield, global head of business development and partnerships at Anthropic, commented on Bain & Company's use of Claude when the two firms announced their partnership on August 25, 2026. He said: "More than 7,000 Bain employees were actively using Claude within weeks of the firm-wide deployment. The speed and breadth of that adoption signal what's possible when the right technology is paired with the expertise to deploy it effectively, and that's exactly what this partnership delivers for Bain's employees and clients." In Corfield's account, technology and deployment expertise work as a pair.